`sandbox.network.deniedDomains` is the Claude Code setting that blocks domains for outbound traffic from sandboxed commands. A denied domain stays blocked even when an entry in `allowedDomains`, the pre-allow list, matches it too. The value is an array of strings using the wildcard, port, and IPv6 syntax of `allowedDomains`. It can go in any settings file (user, project, local, or managed) and is unset by default.

```json
{
  "sandbox": {
    "network": {
      "deniedDomains": ["sensitive.cloud.example.com"]
    }
  }
}
```